**Trying the web console on a local self-hosted Claude Managed Agents stack**

*I'd like to see my sessions in a browser. Does the Docker Compose setup let me do that?*

It does, with one requirement: the console on your server needs single sign-on (SSO). The release includes a mock sign-in provider for trying it. Make sure port 8080 on your machine is free, then restart the stack from the terminal you use for `docker compose`:

```bash
export COMPOSE_FILE=docker-compose.yml:docker-compose.oidc.yml
docker compose up --build -d
```

The export applies only to that terminal, so repeat it in every new one where you run `docker compose`. Stick to throwaway data, because the mock provider issues an administrator's token to anyone who can reach it.